No change goes ahead until the user approves it, according to one Claude marketplace listing for a Facebook and Instagram advertising tool. The work it describes falls into three groups: building campaigns, ad sets and ads; managing budgets, bids, audiences and creatives; and pulling reports that include breakdowns. The listing credits these abilities to Markifact's Meta Ads MCP, and the plugin it presents is Meta Ads by Markifact.